A stock-photo search tool in a design app wraps every exception in the same word, `"failed"`. A throttled request, a bad query and an outage all look identical in what the app sends back to Claude.

On the Claude API, a client tool's error travels in the `content` of a `tool_result` block with `is_error` set to `true`, and that text should be instructive. Say what went wrong and what Claude should try next:

```json
{
  "type": "tool_result",
  "tool_use_id": "toolu_01A09q90qw90lq917835lq9",
  "content": "Rate limit exceeded. Retry after 60 seconds.",
  "is_error": true
}
```

A message like this supplies the context Claude needs to recover or adapt without guessing. The developer replaces the catch-all string with a specific cause and next step for each kind of failure.